Dmitri's MCP server runs database migrations, and he doesn't want a client erasing the record of a migration that is still in progress. He wonders whether refusing would make his server non-conforming.

It would not, according to SEP-1686 (Tasks, created 2025-10-20), the historical record of the experimental tasks feature in the `2025-11-25` Model Context Protocol specification. A receiver, the party that handles task-augmented requests, MAY accept or reject any `tasks/delete` request at its own discretion. It MAY skip deletion support altogether, or allow deletion only in certain statuses. Dmitri can therefore accept deletes only for the terminal statuses (`completed`, `failed`, `cancelled`, `unknown`) and reject the rest. When his server does accept one, it SHOULD remove the task together with all associated results and metadata. The draft specification relocates tasks to the `io.modelcontextprotocol/tasks` extension (SEP-2663).